Sales outbound work can call for leads to be enriched and scored through bulk web search, while e-commerce and merchandising work can call for product catalogs to be enriched and categorized. SEO and localization involve generating, rewriting and translating content at scale. Other jobs include classifying large datasets and cleaning, standardizing and deduplicating messy data. In Google Sheets, all five are listed uses of the row-by-row bulk AI processing in Autosheet, a Claude marketplace plugin.